# Ask the platform desk: my ranking requests sometimes run out of tokens

*I rank supplier bids with Claude Sonnet 5.5 on the Claude API, using structured outputs so the reply matches my JSON schema. I run adaptive thinking at `medium` effort. A few responses end with `stop_reason` set to `"max_tokens"`, and some rankings are wrong. What should I change?*

Start with the cut-off responses. At `low` and `medium` effort with structured outputs, Claude Sonnet 5.5 occasionally keeps thinking until it reaches `max_tokens`, the limit that covers both thinking and reply. This almost never happens at `high` or above. Count any response with that `stop_reason` as a failure and retry it, including when the text happens to hold valid JSON. Size `max_tokens` so that the thinking and the JSON both fit, and stop at the amount you're willing to spend on a single attempt.

For the wrong rankings, put this sentence last in your system prompt:

```text
Think the problem through before you answer.
```

Under adaptive thinking, it makes Claude Sonnet 5.5 think before answering more often. How much it gains depends on effort:

- At `low` or `medium`, accuracy goes up but stays short of what `high` reaches, and the added output tokens are larger than at `high`.
- At `high`, accuracy comes close to `xhigh` for a modest increase in output tokens.
- At `xhigh`, accuracy on these tasks is the highest even without the sentence, and output tokens exceed those at `high`.

Moving to `high` with the sentence addresses both of your symptoms. Stay on adaptive thinking: under `between_tools`, the setting that removes up-front thinking, the sentence has no effect in a request without tools.